**Q: I've collected a pile of Claude API examples in Python. How much rewriting will it take to run them on Claude Models on Google Cloud (Anthropic managed)? Do the model names change?**

Change the import and the client constructor. A Claude API sample begins like this:

```python
import anthropic

client = anthropic.Anthropic()
```

Replace those lines with:

```python
from anthropic import AnthropicGoogleCloud

client = AnthropicGoogleCloud()
```

Leave the model ID alone. The service shares its model IDs with the Claude API, so a `client.messages.create` call with `model="claude-opus-5-5"` stays as written. There is one exception to plan for: a sample that depends on a feature this service doesn't support won't run, so check the short list of unsupported features before you try it.